Building and testing a functional prototype before showing it to anyone became part of the design workflow at Block, according to Anthropic's case study. A designer can point to a web page in Figma and ask for a functioning version, removing nearly all of a barrier that once kept many ideas from becoming prototypes, in the account of Block engineer Bradley Axen. The tool behind this change is codename goose, Block's AI agent powered by Claude in Databricks.